**Q: I'm pretty new to this. I paused a tool call in Claude Code with a `PreToolUse` hook that returns `"defer"`, and later the MCP server for that tool went down. Now I resume with `claude -p` and a message, but Claude never answers it. Is my prompt getting lost?**

Your prompt isn't reaching Claude. While a deferred call is pending and its tool is unavailable, Claude Code doesn't pass along any prompt you send, and the run exits with code 1. You can confirm the cause in the `result` field, which starts with this text, where `<tool>` is the tool's name:

```text
<tool> isn't available, so its deferred call didn't run.
```

To move on, either run the pending call or drop it. This behavior applies from v2.1.319; earlier versions answered the prompt without the tool's result and dropped the call.